**Help desk replies: tickets sent to a Claude organization administrator**

**Ticket 1: "My saved prompts aren't in the new Workbench."**
The July 17, 2026 sunset notice for the legacy Claude Console Workbench warned about this. Saved prompts, variables and evals were not supported in the updated Workbench at platform.claude.com/playground. The notice offered an export from the banner and under **Organizational Settings**, and set August 17, 2026 as the end of access to the legacy tool.

**Ticket 2: "I made a three-day API key and got no warning email."**
That fits the rule from July 8, 2026: Anthropic emails the creator before expiration for keys with a lifetime of at least 7 days. The expiration is picked at creation, as a preset, a custom duration or **Never**, at platform.claude.com/settings/keys for API keys or platform.claude.com/settings/admin-keys for Admin API keys. Your older keys were not changed by this feature.

**Ticket 3: "Can I withdraw an invite from a script?"**
For a Claude Enterprise (claude.ai) organization, yes. The Admin API beta of July 14, 2026 opened to all such organizations and covered sending and withdrawing invites, listing members, looking up a member by email address, changing roles and removing members. None of these member or invite requests took a beta header.

**Ticket 4: "Does a `cmek_preserve` event mean a person acted?"**
The event alone does not show that. A July 10, 2026 clarification to the Access Transparency documentation said that a preservation event is written whether a human reviewer or an automated safety pipeline initiated it. That update also added the reason codes `policy_violation_investigation` and `csae_report`, an example payload and a filter example.